One command disappeared from Claude's file-editing tool when the Claude 4 version arrived on April 29, 2025. Of the original set of `view`, `create`, `str_replace`, `insert` and `undo_edit`, only `undo_edit` was dropped, and the remaining capabilities stayed in place. The same release renamed the tool so that its name reflected the `str_replace`-based design. This version of the text editor tool carried the identifier `text_editor_20250429`.